Growth of 2-5% a month, calculated as new subscribers minus unsubscribes over the total list, is the benchmark for list growth rate. Fewer than 0.5% of delivered emails producing an unsubscribe is the mark for unsubscribe rate, and conversions on 1-5% of delivered emails is the range for email conversion rate. Total revenue divided by emails sent, called revenue per email, is listed only as "Varies". All four entries sit in the email table of the performance-report skill, in the marketing plugin of Anthropic's knowledge-work-plugins repository.